**Cleanup and stream lifecycle methods in the Zoom Probe SDK**

The cleanup and stream lifecycle methods of the Zoom Probe SDK are described as "critical for stable page behavior" by the Probe SDK validation notes in the partner-built Zoom plugin for Claude. Those notes, kept in the GitHub repository anthropics/knowledge-work-plugins, list this point among the lifecycle and architecture patterns confirmed by checking the sample repository `zoom/probesdk-web`, next to `Prober` initialization followed by staged diagnostics.